An escape-room company has an agent that assembles puzzle packs. It calls the GitHub API without trouble, yet a command that downloads a typeface from another site began to fail after the developer routed sandbox traffic through a proxy.

The proxy is `cma-egress`, the egress gateway of self-hosted Claude Managed Agents, and the failure follows from its two limits. While the gateway is on, it's the sandboxes' only path to the internet. It also connects to nothing but the hosts named in the server's `egress.allowed_hostnames` setting. The typeface site was never added to that list.

The developer should go through the agents' commands, note every host they download from, and list each one. An entry has to be an exact public hostname such as `api.github.com`. Wildcards aren't allowed, so two subdomains of the same site need two entries.